`zoom_events:update:registraion_question` is the granular OAuth scope for updating Zoom Events registration questions, spelled "registraion" in the scopes reference of the partner-built Zoom plugin in Anthropic's knowledge-work-plugins GitHub repository. It applies both to updating questions for an event and to updating them for a ticket type. Listing is shared the same way through `zoom_events:read:list_registration_questions`. The admin forms are:

```
zoom_events:update:registraion_question:admin
zoom_events:read:list_registration_questions:admin
```